An outline with thirty headings is open on the screen of a developer at a community theater's box-office app. Each heading is something he imagines Claude could get wrong when writing nightly seating summaries, and he hasn't yet seen Claude attempt one.

When building an Agent Skill on Claude Platform (instructions that Claude loads from a `SKILL.md` file when relevant), evaluations come before extensive documentation. He should first run Claude on representative tasks without any Skill and document the specific failures or missing context that appear. Then he builds three scenarios that test those gaps. If Claude mislabels accessible seats, for instance, one scenario checks exactly that. This order ensures that the Skill solves real problems rather than documenting imagined ones. There is currently no built-in way to run such evaluations, so he creates his own evaluation system.